**Surely the MCP tunnel's TLS cert is one of those things I can ignore after install? Most of our certs look after themselves these days.**

This one stays on your list. If you operate a Docker Compose deployment of MCP tunnels for Claude Platform (research preview), you are responsible for monitoring when the server certificate expires and for renewing it before that date. The certificate in question is `data/tls.crt`, which the proxy uses for the inner TLS handshake. In the manual flow, the `openssl` signing command issues it with `-days 90`, and you renew by signing a new one with your existing CA. With programmatic access, the setup component performs the renewal when you run it:

```bash
docker compose run --rm setup renew-cert --output=dir:/data
```